A hardware integration is running slower than planned, and an operations director hesitates to mark it as anything but on track. Her draft report also ends with a general plea for support. The stakeholder-update skill in Anthropic's product-management plugin speaks to both choices.

It uses three status colors: Green for on track, Yellow for at risk and Red for off track. These should reflect reality, not optimism, and the skill adds, "Yellow is not a failure — it is good risk communication." Progress slower than planned fits its definition of Yellow, and flagging risk earlier leaves more options.

An ask, meaning a request made of the reader, should be specific and actionable. The skill says that "We need help" is not an ask, while "We need a decision on X by Friday" is one.